# A pairing session: tuning thinking depth on Claude Opus 5.6

*Two engineers are editing a shell script that calls the Claude Messages API with cURL.*

**Priya:** I want Claude Opus 5.6 to think harder about these scheduling puzzles. Where does the token budget go?

**Marcus:** Nowhere. Opus 5.6 returns a 400 for a thinking budget, and so do Claude Sonnet 5.6 and Claude Opus 5.5. On those three models you set depth through `output_config.effort`.

**Priya:** Our script never sets that.

**Marcus:** Then it runs at `medium`, their default. Claude Opus 5 defaults to `high`, which may be the level you remember.

**Priya:** Do I have to turn thinking on first?

**Marcus:** It's always on for these three. Dropping `thinking` is the same as sending `{"type": "adaptive"}`. Adaptive is the recommended mode for Opus 4.6 and later, Sonnet 4.6 and later, and Claude Fable and Mythos 5/5.1/5.2, so I like writing it out.

**Priya:** And for the trivial prompts, I send `{"type": "disabled"}`?

**Marcus:** That's a 400 on Opus 5.6, Sonnet 5.6 and Opus 5.5, whichever effort you choose. Adjust effort for those prompts too. Here's the call for the hard ones: a POST to the Messages endpoint with three headers.

```bash
curl https://api.anthropic.com/v1/messages \
  -H "Content-Type: application/json" \
  -H "x-api-key: $ANTHROPIC_API_KEY" \
  -H "anthropic-version: 2026-10-21" \
  -d '{
    "model": "claude-opus-5-6",
    "max_tokens": 16000,
    "thinking": {"type": "adaptive", "display": "summarized"},
    "output_config": {"effort": "high"},
    "messages": [{"role": "user", "content": "Fit five 40-minute meetings into two rooms between 9:00 and 11:00, or explain why it cannot be done."}]
  }'
```